**Sending a version string when updating a workspace member**

A request that changes a User's workspace role through the Claude API may carry a version string in its headers, and it may also leave that header out. Anthropic's sample call to the beta Update Workspace Member endpoint sends the date-shaped value `2026-10-21`. The optional header that holds it is named `anthropic-version`:

```
anthropic-version: 2026-10-21
```